A Python terminal script at a translation bureau prints "None" beside some translators' names where their Claude cap should be, and it carries a hand-written loop for fetching more results.

The Python SDK covers both needs through the Spend Limits API, available to Claude Enterprise organizations only. The effective limit is the one that applies to each member, and the method sits under `client.beta`:

```python
client = anthropic.Anthropic()

effective_limits = client.beta.organization.spend_limits.effective.list(limit=20)

for effective_limit in effective_limits:
    scope = effective_limit.scope
    if scope.type == "user":
        amount = effective_limit.amount or "unlimited"
        print(f"{scope.user_id}: {effective_limit.period_to_date_spend} of {amount}")
```

A null amount in an effective row means unlimited, hence the fallback text. The SDK fetches more pages during iteration, so `limit=20` sets the page size, not the total. The example reads an Enterprise Admin API key, which needs `read:spend_limits`, from `ANTHROPIC_API_KEY`. Printed amounts are minor units, cents for USD.